**Jurisdiction assumption in dpa-review**

The `dpa-review` skill, part of Anthropic's privacy-legal plugin for reviewing Data Processing Agreements, assumes the jurisdictional scope specified in the user's configuration. The skill explains that privacy rules, response deadlines and lawful bases vary materially by jurisdiction, contrasting GDPR, state consumer privacy laws and sectoral law. It carries a warning: if the controller, the processor or the data subjects are in a different jurisdiction than the one configured, the review may not apply as written.